**Who renews the certificate and sets up OAuth on a tunneled server?**

A server certificate nearing expiry is yours to renew, and OAuth on every Model Context Protocol (MCP) server is yours to configure. So are guarding TLS private keys and tunnel tokens, limiting network access for the MCP servers and proxy, adhering to deployment guidance, and telling Anthropic when you suspect a breach. Whatever content and traffic passes through is your responsibility as well, along with complying with applicable third-party acceptable-use policies such as Cloudflare's. This is the customer's half of the shared responsibility model for MCP tunnels on Claude Platform, in research preview.